An instructor wants to show bootcamp students how software picks the right passage for Claude, using numbers small enough for a whiteboard. Claude Academy's example of retrieval-augmented generation (RAG), which retrieves text for Claude's prompt, fits the lesson.

It uses an imaginary embedding model that turns any text into two numbers: a medicine score and a software engineering score. After scaling to a magnitude of 1.0, the Medical Research chunk is `[0.944, 0.331]` and the Software Engineering chunk is `[0.295, 0.955]`. A question about what the software engineering department did this year becomes `[0.112, 0.993]`.

Cosine similarity, the cosine of the angle between two vectors, is 0.983 between the question and Software Engineering, and 0.398 between the question and Medical Research. The Software Engineering chunk scores higher, so it is retrieved. Students should be told that the two-number model is a teaching device.